# Timeline: One Number's Path Through a Deck Refresh

This timeline tracks a single illustrative figure, `$485M` becoming `$512M`, through the four phases that the deck-refresh skill lays out for Claude. The skill is part of the pitch-agent plugin in Anthropic's anthropics/financial-services GitHub repository.

**Phase 1: get the data.** The old and new values are established with the user. The deck is untouched.

**Phase 2: read everything, find everything.** The figure is hunted in all its forms, many of which a simple find-replace would pass over. It may differ in scale, appearing as `$0.485B` or `$485,000,000`. Its precision may vary, as in `$485.0M` or `~$485M`. The unit style may be `$485MM`, `$485 million` or `485M`. It may also be embedded in a phrase such as "a $485M business" or in an axis label. The deck is still untouched.

**Phase 3: present the plan, get approval.** This phase is the approval gate. The skill forbids editing until the user has seen the plan, so the old figure remains on every slide up to this point.

**Phase 4: execute, preserve, report.** Only now does the value change, by the smallest edit that accomplishes it. If `$485M` was 14pt navy bold inside a sentence, `$512M` is 14pt navy bold inside the same sentence. Where the figure sits in a table, its cell is changed and the rest of the table is left alone. Nothing else is reformatted, because the skill treats the deck's existing style as correct by definition and tells Claude, "you're a surgeon, not a renovator."